Step 1 of plan-payroll, a skill in Anthropic's Small Business plugin, asks whether payroll is covered. Claude invokes another skill, `cash-flow-snapshot`, and passes it the horizon (the forecast window in days) and the payroll date. Four things come back: a 30/60/90-day forecast, named risk flags, a chat summary and an XLSX file. The forecast math, the confidence bands and the CSV fallback belong to cash-flow-snapshot, and plan-payroll instructs Claude not to rebuild any of them.